**Q: Zoom Cobrowse SDK: who are the participants in a session, and how does each one connect?**

There are two roles, according to the get-started guide in the Zoom plugin for Claude (in Anthropic's knowledge-work-plugins repository).

The first is the **customer**, identified by `role_type=1`. The customer side integrates the Cobrowse SDK into its website.

The second is the **agent**, identified by `role_type=2`. The agent uses an embedded iframe to interact with the customer.

The `role_type` number is the value that goes into each participant's JSON Web Token payload, so a customer token carries `1` and an agent token carries `2`. The guide's walkthrough builds a customer-initiated session, which it describes as the most common pattern.